**Worked example: one MCP tool call that needs third-party access**

This walkthrough follows the non-normative example in the Model Context Protocol (MCP) 2026-07-28 specification, which shows one possible implementation. It uses URL mode elicitation, where a server asks the client to send the user to a web address.

1. The client sends `tools/call`. The server finds that it needs third-party authorization for this user.
2. The server answers with an `InputRequiredResult`. It contains an `elicitation/create` request with `mode: "url"` and `url: "https://mcp.example.com/connect?..."`, along with a `requestState` that encodes information about the original request and user.
3. With the user's consent, the client opens the URL in a browser. The address is a connect route on the MCP server itself. There the server confirms two things: that the user is logged into the MCP server or the MCP authorization server, and that the elicitation user matches the session user. It then redirects the browser to the third-party authorization endpoint.
4. The user consents to scoped access for the MCP server. The third-party authorization server sends the browser to the MCP server's `redirect_uri`.
5. The MCP server confirms that this `redirect_uri` is its own, trades the authorization code for OAuth tokens, and binds the tokens to the MCP user identity.
6. The user retries the original request. The client repeats `tools/call`, now with the `ElicitResults` and the `requestState`.
7. The server retrieves the token bound to the user and calls the third-party API.

The sequence can stop early. A user may decline or cancel, and a client may fail to process the request. Servers MUST handle all three cases and SHOULD NOT assume that an elicitation will always succeed.